**Questions a finance team asks about Claude Security launch credits**

Claude Security is Claude's codebase vulnerability scanner, available in beta on Enterprise plans. These answers cover its launch offer, which ends December 31, 2026.

*How large is the credit, and do we qualify if we bought through AWS?*
Claude Enterprise organizations are eligible, and that includes Claude Enterprise purchased through AWS Marketplace. The credit is up to $25,000 of Claude Security usage per month for two consecutive months, each measured from your start date to the same date a month later.

*Can we save unused credit for the second month?*
No. Whatever is left at the end of a month does not roll forward.

*Is there a form to fill in?*
There isn't. The credits attach automatically to usage in the new Claude Security experience, and projects that were moved to the new experience count. Usage in the earlier version wasn't covered, so those scans were billed normally.

*Will this eat into our committed spend or prepaid credits?*
The promotional credits are used before your committed spend or usage credits, and they are separate from any prepaid usage credits. If a month's usage reaches $30,000, the offer covers up to $25,000 and the rest is charged at direct token cost. The same rate applies to all usage after the offer ends.

*Which legal terms govern it?*
The Claude Promotional Credit Offer Terms also apply, including their rules on when credits can be forfeited and when the offer can change. Where those terms and the Claude Help Center article on Claude Security differ about this offer, the article controls.